An infrastructure developer likes that his terminal sessions in Claude Code run commands without asking him to approve each one, and he wants the same in a scheduled CI job. He assumes that the job will halt if too many actions get blocked, as he has seen at his desk.

The feature is auto mode, and it works with `claude -p`, the run-once form, when the mode is passed explicitly:

```bash
claude -p "Fix the failing lint checks." --permission-mode auto
```

His assumption doesn't hold, though. In a non-interactive run, when auto mode's classifier blocks an action, that one action is denied and Claude carries on. Repeated blocks don't pause the run the way they do in a terminal. He should read how the thresholds apply to non-interactive runs before relying on auto mode in CI.